Priya runs an internal support channel where Claude works in sessions, and she wants to control which websites those sessions can reach. The fitting tool is a Bundle Domain, a network rule that belongs to a Claude Tag Bundle and allows or blocks requests in the sessions that can use that Bundle. She creates one with the Create Bundle Domain endpoint, part of the beta Claude API:

```
POST /v1/organizations/claude_tag/bundles/{bundle_id}/domains
```

Two limits matter for her plan. In an Anthropic-hosted environment, the rule leaves Claude's fetch tool untouched, and it also has no effect on API requests and Git operations on GitHub. A block is not final either, because a Bundle attached closer to the channel can override it. Priya should check those nearer Bundles before she counts on a host being unreachable.